**Q: New to this. Do I have to fill out a form to get Claude to do something every week?**

No form is needed. In any Claude conversation, say what you want done and how often, for example:

> Every Monday at 9 AM, summarize last week's messages in my team's Slack channels.

Claude may ask a few questions about the details first. If it asks you to confirm, check the task name, schedule, and instructions, then select **Schedule**. That creates a scheduled task, and a new summary arrives each Monday.

The steps differ in the legacy interface, where the message box shows **Chat** and **Cowork**. There, select **Scheduled** in the left sidebar, then **New task > Create with Claude**.